# Recipe: signature-box coordinates from scanned pages with Claude vision (Python, Pillow)

**Goal.** Get bounding boxes from the Claude Messages API that apply to a scan without conversion. Resizing before upload is the most reliable method, because the file you hold is then exactly the image Claude processes.

**Step 1: resize.** This helper returns the size Claude would choose. Its defaults suit standard-tier models; pass `max_edge=2576, max_tokens=4784` for the high-resolution tier.

```python
import math

def resized_size(width, height, max_edge=1568, max_tokens=1568):
    def fits(w, h):
        return (
            math.ceil(w / 28) * 28 <= max_edge
            and math.ceil(h / 28) * 28 <= max_edge
            and math.ceil(w / 28) * math.ceil(h / 28) <= max_tokens
        )

    if fits(width, height):
        return (width, height)
    if height > width:
        resized_h, resized_w = resized_size(height, width, max_edge, max_tokens)
        return (resized_w, resized_h)
    aspect_ratio = width / height
    lo, hi = 1, width
    while lo + 1 < hi:
        mid = (lo + hi) // 2
        if fits(mid, max(round(mid / aspect_ratio), 1)):
            lo = mid
        else:
            hi = mid
    return (lo, max(round(lo / aspect_ratio), 1))

# image is a Pillow image
sent = image.resize(resized_size(*image.size))
```

Under standard-tier limits, a 1075×1520 A4 scan becomes 924×1307.

**Step 2: send it unpadded.** Claude adds its own padding, which does not move the coordinate origin.

**Step 3: request pixels.** For example: "Return the signature box as `[x1, y1, x2, y2]` in pixel coordinates."

**Step 4: use the values on `sent`.** For normalized values, divide by 924 and 1307. Dividing by the original 1075×1520 or by the padded dimensions gives wrong results.

**Step 5: add a guard.** A new scanner or a model on another tier can bring server-side resizing back without any warning. Setting `"transformations": {"oversized_image": "error"}` on the image block makes the API reject an image that it would otherwise shrink, so the drift shows up as an error.